**Q: Two oddities: `claude agents --json` lists a session called something like `my-app-3f` that I never named, and I found a transcript with `.orphaned-` in its name. What are they?**

Both come from Claude Code v2.1.196. In that release, interactive sessions you never named began carrying a default name such as `my-app-3f` in session listings and in `claude agents --json`.

The `.orphaned-` suffix marks a transcript that was misread as empty on restart. Claude Code began renaming such a transcript with that suffix instead of deleting it. `claude agents` is the command for agent view, the screen for background sessions, which is in research preview.